Fetched URLs and request metadata might be kept by a website's publisher when Claude retrieves a page or PDF from that site. The publisher's own policies decide what is retained. This possibility exists even though the retrieval feature is eligible for zero data retention on Claude Platform (restrictions apply to Covered Models). The caveat is one of the data handling details of the web fetch tool, `web_fetch`, used in the Messages API.